An enterprise that wants Claude Code in its GitLab pipelines to run entirely on its own cloud infrastructure has two options: Amazon Bedrock or Google Cloud's Agent Platform. Choosing one of them does not change how developers work, because the experience matches what they get otherwise. Both options belong to Claude Code GitLab CI/CD, which is in beta and also offers the Claude API as a provider.